# Worked Example: A Product Launch With Claude Code and No Code Changes

A marketer preparing a launch has a signups export, an ad performance export, and a draft blog post. Claude Code can work on all three.

**Signups.** A data file reaches Claude Code when it is dragged into the prompt or @-mentioned, which means typing `@` to reference the file. The marketer sends:

```text
read @reports/q1-signups.csv, summarize the key patterns, and write the results to an HTML page with charts, then open it in my browser
```

**Headlines.** The second file feeds a writing task with a count and a character limit:

```text
read @ads-performance.csv, find the underperforming headlines, and generate 20 new variations that stay under 90 characters
```

**The post.** The draft will go to legal, so the marketer asks for a pre-review that names the problems to look for:

```text
review launch-post.md for unsupported claims, missing attributions, and brand-guideline issues and list anything I should fix before it goes to legal
```

This pass catches issues ahead of the formal review, which still follows.

**Why the answers fit.** Each prompt says what shape the result should take: an HTML page with charts, 20 short variations, a list of fixes. Naming the format, length, or audience makes an explanation suit its intended use. The same move works for a question about the product's code:

```text
explain how the payment retry logic works as an HTML page with a diagram, then open it in my browser
```

Should the marketer want one format on every response without asking each time, setting an output style in Claude Code makes it the default.